**Q: Does every vendor on Claude Platform use enrollment links to get customers zero data retention, or are there exceptions?**

Some cases go another way. Enrollment links are for vendors whom Anthropic told that their end customers apply directly for zero data retention (ZDR). If you check and mark eligible end customers yourself, follow the process for checking which end customers are eligible instead. If your end users can't direct or prompt the model, or if you use a cloud platform, each case has its own guidance to read first. For an end customer that also wants Enterprise Frontier Safeguards, you use two processes: the application path for ZDR, and the separate process for onboarding a customer who applies to Anthropic for Enterprise Frontier Safeguards.